Obtaining and storing an ID Token is the MCP client's first goal when authorization runs through an enterprise identity provider (IdP). The client gets there by sending the browser to the IdP for the user's login, collecting the authorization code that the IdP passes back via the browser, and presenting that code to the IdP in a token request. At that point the user is logged in to the client. These steps open the flow in SEP-990, a Model Context Protocol proposal created on 2025-06-04 and preserved as a historical record.